A parking-permit renewal helper lets Claude work through a city's website. Its developer reasons that the final screenshot shows everything, so after a turn with three browser calls the helper sends back one result. The Claude API rejects that request.

The browser use tool (`browser_toolset_20260801`) requires an answer to every call. For each `tool_use` block, the application puts one `tool_result` into a new `user` message. The result's `tool_use_id` matches the block's `id`, and the result repeats the block's `toolset_name`. Three calls mean three results in that message, each shaped like this:

```json
{
  "type": "tool_result",
  "tool_use_id": "toolu_01D7FLrfh4GYq7yT1ULFeyMV",
  "toolset_name": "browser",
  "content": [{ "type": "text", "text": "Clicked element ref_3." }]
}
```

A short text acknowledgment is enough for a click or typed text; a screenshot isn't needed after every call. Calls that failed or were skipped still get a result, marked `is_error: true`.